Verification is required for two of the Claude models on Amazon Bedrock's `bedrock-mantle` endpoint. Those two are also the ones offered with limited availability, although both are active there. Their model IDs, with the `anthropic.` provider prefix that the endpoint uses, are `anthropic.claude-mythos-5` and `anthropic.claude-mythos-5-1`, which correspond to Claude Mythos 5 and Claude Mythos 5.1.